A developer experience lead keeps her company's Claude Desktop plugins in a git repository and has been emailing the link to each new hire. She wants the plugins to appear inside the app, and later she wants different teams to get different repositories.

The managed key `allowedPluginMarketplaces` (type `object[]`) covers this. Claude Desktop v1.17377.1 (2026-06-30) added it: plugin marketplace git URLs configured by an administrator appear under the Directory's Organization tab. At that release it was MDM-only, set through device management and not through bootstrap JSON.

Per-team delivery became possible in v1.19367.0 (2026-07-07). That release, which marked the key as beta, let the bootstrap server (the remote source of configuration) deliver it per user. Machines on releases between those two needed the MDM route.